**My skills repo for Claude Tag is ready on GitHub. Where do I hook it up so it stays in sync?**

Register it as a plugin marketplace. For a github.com repository, the GitHub connector must be enabled for your organization first.

1. Open **Organization settings > Plugins & skills** (`https://claude.ai/admin-settings/skills?tab=inventory`), click **Add**, and choose **Sync from GitHub**. If your organization settings show **Policy** as its own page, open **Plugins** instead, click **Add plugins**, and choose **Sync from GitHub**.
2. Select the repository. It must be private or internal, since public repositories can't be selected.
3. Check that **Sync automatically** is on.
4. Click **Create**.